A training coordinator at an architecture firm wants two separate lists: the Claude add-ons that the firm itself maintains, and the ones that employees have built in their own collections. The administrator helping her has been sorting one mixed export by hand.

On the List Plugins endpoint of the Claude API, `GET /v1/organizations/plugins`, the optional `owner_type` query parameter makes that split. It takes one of two values. `organization` returns Plugins in the organization's plugin marketplaces, and `user` returns Plugins in members' personal plugin marketplaces. The employee-built list comes from this request:

```bash
curl 'https://api.anthropic.com/v1/organizations/plugins?owner_type=user' \
    -H 'anthropic-version: 2026-10-21' \
    -H "Authorization: Bearer $ANTHROPIC_API_KEY"
```

Changing the value to `organization` gives the firm's own list. The Plugins API is limited to Claude Enterprise organizations; Claude Platform (Claude Console) organizations and those with HIPAA readiness enabled cannot use it.